# Glossary: Terms Used with Claude Platform on AWS

**Claude Platform on AWS.** A way to reach the Claude Developer Platform through AWS infrastructure. Anthropic operates it, while three AWS mechanisms surround it: requests are authenticated with SigV4, access is controlled through AWS IAM, and usage is billed through AWS Marketplace.

**Anthropic-operated.** Describes a service that Anthropic itself runs, even when the path to it goes through a cloud provider. Claude Platform on AWS belongs in this category.

**Partner-operated.** Describes a service that the cloud provider runs. Amazon Bedrock is partner-operated, because AWS runs the service. Bedrock is a different product from Claude Platform on AWS, and the two names are not interchangeable.

**First-party API.** The Claude API as Anthropic offers it directly. It is the reference point for the next two terms.

**Same-day parity.** The relationship between Claude Platform on AWS and the first-party API. The API surface of the two matches on the same day, and this follows from Anthropic being the operator. Parity has some per-feature exceptions, so the availability of a specific feature is still worth checking. On Amazon Bedrock, by contrast, release schedules vary.

**Feature subset.** What Amazon Bedrock offers: a portion of the features rather than the full first-party API surface.

**Bare model ID.** A model identifier written exactly as on the first-party API, with nothing in front of it. `claude-opus-5-6` and `claude-sonnet-5-6` are bare IDs, and this is the form that Claude Platform on AWS uses.

**Provider prefix.** A string placed before a model name to identify the vendor. Amazon Bedrock model IDs begin with `anthropic.`. Claude Platform on AWS uses no provider prefix, so `anthropic.` should not be added to a model ID there.